**Where an archived workspace or a new webhook shows up in CloudTrail**

Archiving a workspace, registering an external key, updating a telemetry destination, calling a compliance route and requesting a rate limit increase have something in common on Claude Platform on AWS: each is a control-plane operation scoped to the organization. Vault and webhook actions share their classification for another reason. They involve vault credentials and webhook signing secrets, which benefit from audit logging that is on by default. CloudTrail classifies all of these as Management events.